Bugs resolved 90% faster thanks to automated root cause analysis, and a 50% gain in code quality from AI-enhanced pull request reviews, are two of the outcomes that Anthropic's case study credits to the pilot of Claude Code at Medgate, a European telemedicine company. The study also reports that developing test cases became up to 80% faster during the pilot. Its figure of a 50-99% cut in delivery time applies to some development features only.